**Q: Once Anthropic clears an agent, I figured it gets switched on for the whole company. Is that how they do it?**

No. Anthropic's default posture is what Deputy CISO Jason Clinton calls admin-paced rollout: enable a small group, watch the telemetry, and then expand access. His CISO's guide to agentic AI also limits what an agent is granted. Anthropic's four risk questions, on untrusted content, actions, blast radius and observability, give a picture of the risk, and the principle of least agency says what to do with it. Least agency means granting the narrowest capability that still completes the task. Clinton points readers to Anthropic's Zero Trust for AI Agents white paper to learn more about it.